A user who hits a bug in the Unbounce MCP tools, wants a new feature, is confused by something or simply has praise can have those comments recorded and delivered directly to the team without copying and pasting them anywhere. The `submit_feedback` tool carries the message, and any other kind of feedback qualifies too. In Claude's Unbounce Landing Page Builder plugin, the skill that handles this is `mcp-feedback`.